`ToolUnionParam`, from `anthropic.types` in the Anthropic Python SDK, is the element type of the `tools` list in Anthropic's async tools loop for the Claude Messages API. One list holds both an ordinary custom tool and the wait tool, which Claude calls when it has nothing to do until a result arrives.

```python
from anthropic.types import ContentBlock, MessageParam, ToolResultBlockParam, ToolUnionParam

tools: list[ToolUnionParam] = [
    {
        "name": "run_tests",
        "description": "Run the test suite of one package. A run takes minutes.",
        "input_schema": {"type": "object", "properties": {"package": {"type": "string"}}, "required": ["package"]},
    },
    {"type": "wait_20261101", "name": "wait", "max_wait_seconds": 600},
]
response = client.messages.create(model="claude-opus-5-6", max_tokens=16000, tools=tools, messages=messages)
```

Async tools require no beta header of their own.